`claude_published_artifact_deleted` is an activity type in the Compliance API activity feed, which the Claude API serves at GET `/v1/compliance/activities`. It records that a published artifact was deleted or unpublished, and its `claude_published_artifact_id` field, a string, holds the identifier of that published artifact. The removal may come from the artifact's creator, an organization admin, the Compliance API or Anthropic. A single artifact can have more than one of these activities, for example when its deletion is retried.